`data`, the result rows in a response from Claude Platform's Usage and Cost Analytics API (beta), can be empty even when the organization did spend money. One cause is timing: nothing has landed yet for any part of the range, and the response carries `data_refreshed_at: null`. Another is a bad filter. An ID that the API doesn't know, or a misspelled value in `models[]`, matches nothing and raises no error.